Every morning, a museum's content server drafts audio-guide scripts with Claude. Its credential sits in a config file that three contractors have copied at one time or another. The museum already registers its machines in Okta and would like the server to prove who it is there instead.

Workload Identity Federation (WIF) on the Claude API fits. Okta acts as the workload identity provider and issues OIDC access tokens to an Okta service application through the OAuth 2.0 `client_credentials` grant. The flow has three steps:

1. The server authenticates to Okta, typically with `private_key_jwt`, so no shared secret is stored.
2. Okta returns a signed JSON Web Token (JWT).
3. The server exchanges that JWT with Anthropic for a short-lived access token.

The JWT must come from an Okta custom authorization server, and the built-in `default` server qualifies.